**Q: Import finished on my new laptop, but Claude Desktop on 3P doesn't feel set up. What's left?**

An import into Claude Desktop on third-party (3P) leaves five setup tasks for you:

1. Accept each project's instructions on the project's page.
2. Copy your folders to the new device, and add them again with **Add** next to **Folder** on the same page. The import's last screen lists folders to note.
3. Turn on the plugins, skills and scheduled tasks that you want, since they arrive turned off even if they were on before. Turn a scheduled task off on the old device first, or it runs on both devices.
4. Set up your local MCP servers.
5. Reconnect your connectors.